On Monday, Ingrid picks up last week's enormous Claude Code conversation on Sonnet 5.6, already beyond 400K tokens, and braces for it to be compacted the moment it loads. She starts it from her shell:

```text
claude --resume
```

Claude Code handles this case differently. The auto-compact window is how full the context can get before compaction, and on current native 1M models, including Sonnet 5 and later, it defaults to 400K. When a session starts by resuming a conversation that is already past 400K tokens, the default window is 1M until the conversation compacts. If Ingrid would rather compact sooner, she can set a smaller window with `/autocompact` and a size. To check the window in force, she waits for a reply from Claude and then runs `/autocompact` with no value.